Users watching a long agent run want to hear how it is going, and some prompts secure that by ordering a progress summary after each third tool call. When reviewing such a prompt for Claude Opus 4.8, treat that rule as a candidate for removal and test the agent without it. Throughout long agentic traces, this model gives user-facing progress updates that are more regular and of higher quality.